**Telling how a Claude Agent SDK run ended**

A run can finish with output, fail on an API request such as a rate limit, exhaust its turns, exhaust its budget, or stop for another reason. The result message distinguishes these through `subtype` and `is_error`. A failed API request still reports `success`, so test `is_error` first, and read `result` only on `success`. The limit cases are `error_max_turns` and `error_max_budget_usd`. In TypeScript, inside the loop over `query()`:

```typescript
if (message.type === "result") {
  if (message.subtype === "success" && message.is_error) {
    console.log(`Error: ${message.result}`);
  } else if (message.subtype === "success") {
    console.log(`Done: ${message.result}`);
  } else if (message.subtype === "error_max_turns") {
    console.log("Hit turn limit.");
  } else if (message.subtype === "error_max_budget_usd") {
    console.log("Hit budget limit.");
  } else {
    console.log(`Stopped: ${message.subtype}`);
  }
}
```